A beta header on Claude Platform opens experimental features and new model capabilities to a developer before they become part of the standard API. One example is `managed-agents-2026-04-01`. It is the header required for async tools in Claude Managed Agents, a beta feature on select models in which scripts wait for tool results so that the agent can continue the conversation while a tool runs.